Kwame's backend developers work on Linux, while the desktop app team works on Windows. The checking program that he wants Claude Code to run sits at `/opt/corp/bin/license-scan` on the Linux machines and somewhere else on the Windows ones.

He delivers the check as a hook, a command that Claude Code 2.1.336 or later runs on the developer's computer, from the Enterprise Admin Console. A hook in the organization-wide JSON applies on macOS, Linux, and Windows alike, so the Linux path would reach the Windows team too.

Because Kwame's organization has a parent organization, he can set the hook in the policy of a group whose developers all use one operating system. He opens **Organization settings > People > Permission policies**, opens the Linux group's policy, and adds the hook to the JSON in its **Claude Code** section. A Windows-only group gets its own path.